In Workload Identity Federation, which authenticates workloads to the Claude API with short-lived OIDC tokens from the developer's identity provider, the work was split between the developer and the SDK. As launched on May 4, 2026, the developer's part was configuration: issuers and federation rules were set up in the Claude Console. The SDK's part was automatic, covering both token exchange and token refresh.